**The FederationIssuer object returned on creation**

In the Claude API, a federation issuer is an external OIDC identity provider that an organization trusts for workload identity federation. Creating one with `POST /v1/organizations/federation_issuers` takes very little input and returns a much fuller record. The smallest request body holds only `issuer_url` and `name`:

```json
{
  "issuer_url": "https://token.actions.githubusercontent.com",
  "name": "github-actions"
}
```

Neither `jwks` (how signing keys are obtained) nor `check_jti` (single-use enforcement for tokens that carry a `jti` claim) is sent, so their defaults apply. The 200 response reports `jwks.type` as `"discovery"` and `check_jti` as `true`.

Fifteen top-level fields come back, and they fall into four groups:

- **Identity:** `id`, `type`, `name` and `issuer_url`.
- **Verification settings:** `jwks`, `check_jti` and `max_jwt_lifetime_seconds`.
- **Key polling:** `jwks_polling_disabled_at` and `poll_status`.
- **History:** `created_at`, `created_by_actor_id`, `updated_at`, `updated_by_actor_id`, `archived_at` and `archived_by_actor_id`.

Two of the fields are nested objects. In discovery mode, `jwks` contains `type: "discovery"`, `ca_cert_pem` (an optional custom CA for TLS verification of the key fetch) and `discovery_base` (set when the discovery URL differs from `issuer_url`). The `poll_status` object describes Anthropic's polling of the issuer's keys through `consecutive_failures`, `last_fetched_at` and `next_poll_at`. It can also be null, typically for inline-key issuers, before polling has started, or when the status is temporarily unavailable.